When Claude has been asking CAIS's assistant, CAISey, about one household and then needs to ask about a second household, it starts a new thread for that question. The same applies to a question about a fund in which no client is named. Each thread therefore holds a single subject, as required by the CAISey rules that Anthropic's Claude for Financial Advisors plugin keeps in `providers/cais/ask-caisey.md`.